**Q: I assumed Claude Code self-hosted runner metrics were all anonymous numbers, but I'm seeing an email address in one. Is that expected?**

Yes. `claude_code_self_hosted_runner_locked_account{email}` carries the account email as its label value. The series appears once the runner has locked to a user and a session token with an `act.email` claim has been issued. You won't see it on a runner locked to a Claude Tag agent, because those session tokens have no `act.email`.

If many people can read your metrics store, drop or hash the `email` label at scrape time, for example with Prometheus `metric_relabel_configs`. The runner is the process that executes Claude Code cloud sessions in a self-hosted environment, a public beta feature on Team and Enterprise plans.